In a birdwatching log app, members type `/today` to list the day's sightings, and replies follow a field-notebook layout. Both worked through slash commands and output styles in the Claude Agent SDK. The app is now moving to Claude Managed Agents (beta), where the client handles both features.

There are two places to apply them: before sending a `user.message` event, or after receiving an `agent.message` event. This Python code expands the shortcut on the way in, given an existing `session`:

```python
if text == "/today":
    text = "List today's sightings, grouped by species."

client.beta.sessions.events.send(
    session.id,
    events=[{
        "type": "user.message",
        "content": [{"type": "text", "text": text}],
    }],
)
```

For the layout, the client can add formatting instructions at that same point, or reshape the text blocks of each `agent.message` event before showing them. The work shifts to the client because Anthropic now runs the agent loop.